**If I share a chat where Claude pulled my Outlook emails, what do my coworkers actually see?**

They see less than you do. In a Claude chat that uses the Microsoft 365 connector with a work or school account, the person who requested the chat can view both the tool call results, meaning the data the connector returned, and Claude's response built from them. Other users shared on the chat see only Claude's response, though that response incorporates the results.

Files are worth a separate check before you share. Members of your organization may also be able to open Microsoft 365 files that Claude gave you in the chat.